**Permission modes and terminal access in the Claude Code VS Code extension**

The permission mode, the setting that controls when Claude asks for approval, also decides whether Claude asks before looking up your terminal commands or open tabs (extension version 2.1.339 or later). A permission rule that you add takes over from the mode.

- **Manual** or **Accept edits**: Claude asks by default. The **Allow reading this terminal text?** prompt displays the text Claude would receive.
- **Auto**, **Plan**, or **Bypass permissions**: Claude might not ask. The exception is when you have a `Read` deny rule, in which case it asks before reading your terminal.